**Worked example: matching a triage request to YouTrack plugin tools**

The YouTrack plugin from the Claude marketplace gives Claude a set of tools, meaning named operations that it can call in YouTrack. This example takes one request apart and shows which tool names correspond to each piece.

Suppose a team lead writes: "In our mobile app project, find the issue about the login crash, read the discussion, give it to Dana, tag it, link it to the related issue, and log my time on it."

1. **Identify the project.** The plugin's project lookups are `find_projects` and `get_project`.
2. **Locate the issue.** Searching is the job of `search_issues`, and `get_saved_issue_searches` covers saved searches.
3. **Read it.** The issue itself corresponds to `get_issue` and its discussion to `get_issue_comments`. A fifth reading tool, `get_issue_fields_schema`, concerns the schema of issue fields.
4. **Identify the people.** Dana is a case for `find_user`, while "my" points to `get_current_user`. Had the request named a group instead of a person, `find_user_groups` and `get_user_group_members` would be the relevant pair.
5. **Make the changes.** Reassignment maps to `change_issue_assignee`, tagging to `manage_issue_tags` and linking to `link_issues`.
6. **Record the time.** Time logging has its own tool, `log_work`.

Four issue-writing tools go unused in this request. A note left on the issue would call for `add_issue_comment`, and a general edit for `update_issue`. If no issue about the crash existed yet, the plugin offers two ways to start one, `create_issue` and `create_draft_issue`.